A coding-bootcamp instructor, Rosalind, is writing a handout for students who will build a flashcard app on the Claude API. She wants the handout to show how an add-on gets into Claude Code, both by typed commands and by a plain request.

The `claude-api` skill makes a good example. This open-source Agent Skill, which supplies Claude API reference material, is bundled with Claude Code but can also be installed as a Claude Code plugin. The manual route takes two commands, marketplace first:

```text
/plugin marketplace add anthropics/skills
/plugin install claude-api@anthropic-agent-skills
```

The marketplace is added as `anthropics/skills`, while the install command refers to `anthropic-agent-skills`. The other route is to ask Claude Code to do it:

```text
Install the claude-api plugin from the anthropics/skills plugin marketplace
```